A terminal that stays open waiting for remote connections, prints a URL for another device, and shows a QR code when you press spacebar is running the server mode of Remote Control, the Claude Code feature for using local sessions from a phone or browser. Once a remote session is active, that same terminal displays tool activity and the status of the connection. You get this mode by going to your project directory and running `claude remote-control` or its shorter alias:

```bash
claude rc
```